**I push nearly everything to subagents in Claude Code to save context, and I figure the answers come out better too. Good practice?**

Neither reason holds up well now. Running out of context is rarely the problem anymore, since Claude Code compacts conversations automatically. And handing the same task to a subagent doesn't make the answer any better.

Subagents are still great for three jobs: parallel work, keeping noisy output out of your way, and independent review. Each of those costs extra tokens, so use them for a purpose.

Review deserves a distinction. A fresh reviewer helps because it hasn't seen your reasoning, and that is a different thing from delegating the task.